Starting a timer, stopping it, logging time and correcting time can all be done without leaving Claude. So can checking a time report, checking the budget of a project, listing invoices and drafting invoices from work that has been tracked. These are the actions that the Claude marketplace listing names for its Harvest plugin, which works with the user's Harvest account.